Runners using a marathon-training coach on Claude Opus 5.5 can change their goal time, and the app overwrites that figure in the first message. Requests keep succeeding, but some plans still reflect the old goal.

Overwriting the message fails the prefix check, which requires everything before a thinking block to match what was there when Claude produced it. Claude Opus 5.5 is marked "Possible 400 error," as are Claude Fable 5.1, Claude Sonnet 5.5, and Claude Haiku 5.5. With `prefix_mismatch_behavior` unset, these models can accept a failing request silently. The failing blocks then reach the model like any other input, they are billed, and Claude works from reasoning about content that has since changed.

The same request could also get a 400 error, so the code should handle both cases. Stating the new goal in a new message at the end avoids causing the failure.